A marketing coordinator at a law firm sees a useful answer that a colleague obtained in Claude from the firm's Thomson Reuters legal assistant, and she asks whether getting it this way gives the firm more freedom with the material. It does not. Under the Usage Terms on the CoCounsel Legal connector's listing page, Thomson Reuters content accessed through the connector remains Thomson Reuters content, and so does any output containing it.

That content stays subject to the Usage Terms and to the Agreement, meaning the organization's agreement with Thomson Reuters for CoCounsel Legal. Connecting through the connector grants no additional rights to it. The permitted use is limited to the organization's "ordinary internal business purposes," so the coordinator has to measure any planned use of the answer against that limit.